`/mnt/session/outputs/` is the directory whose files show up as session outputs in the "Ship Your First Managed Agent" workshop on Claude Managed Agents. According to the workshop's AGENTS.md, files the agent writes under that path appear in the following listing a few seconds after the turn ends:

```python
files.list(scope_id=session_id)
```